A homeware retailer's product lead notices two kinds of requests in her app's chat. One customer wants help choosing a good kettle. Another is setting up a first apartment and needs things for several rooms that must fit together. She wonders whether one set of instructions should serve both.

Anthropic's GitHub repository anthropics/commerce-agents keeps them apart. Its shopping agent has a skill named `planning-goals`, at `shopping-agent/skills/planning-goals/SKILL.md`, for planning a set of items toward a goal such as an event, a trip or a project. It applies where the request comes together only as several purchases with a structure between them, and it also covers later changes to a plan the agent presented. The apartment falls inside that scope. The kettle does not, because the skill is not needed for a single item, however carefully chosen.